**Are refusal fallbacks in the Anthropic SDKs only shown as client-side code?**

*I assumed that falling back after a refusal is something I have to wire up entirely in my own client. Is that the only pattern the official samples demonstrate? I'm on TypeScript.*

No, the samples show two approaches. One lives in your client, where you register middleware with the SDK. The other is server-side and uses the `fallbacks` parameter. The refusal-fallback examples also cover fallback state. For TypeScript, you'll find them in the `examples/` directory of `https://github.com/anthropics/anthropic-sdk-typescript`, so you can read the middleware version and the `fallbacks` version before choosing. The other Anthropic SDK repositories include refusal-fallback examples as well, apart from the Rust repository.